**I'm the admin for our Claude Enterprise rollout and I'd like to jump straight into setting up groups and spend caps. Is there any reason to wait?**

Do two things first. Name who owns each of the five rollout decisions: Structure & Identity, Access, Governance, Spend and Visibility. Then run an intake, a questionnaire about your company that flags which of those decisions need extra attention.

The order matters because a decision with no owner is one of the quickest ways a Claude Enterprise rollout stalls. Groups belong to Structure & Identity and caps belong to Spend, so both tasks you mentioned are decisions that should have a named owner before you settle them. Spend in particular usually lands with whoever commits the budget.